A retry loop wraps every call in the Go provisioning service of a photo-captioning product. Its next job is making a Claude workspace that uses the company's activated Google Cloud Storage bucket from the start.

With Enterprise Frontier Safeguards (EFS, in beta), the Admin API's Create Workspace request accepts the same `inference_data_privacy` settings as an attach. The name is `InferenceDataPrivacy` in Go and C#, and `inferenceDataPrivacy` in Java and PHP. The settings look like this:

```json
{
  "safeguards_storage": {
    "type": "external",
    "external_storage_id": "estrg_01SDCCSbTxrXDpWc1phhtcfK"
  },
  "human_review": {"type": "disabled"}
}
```

The new workspace uses EFS, even if the organization has Legacy Zero Data Retention (ZDR). The retry loop needs one exception: `workspace_created_incomplete` means that the workspace exists, so the service must not send the request again.